**Design note: moving an application from the first-party Claude API to Claude in Microsoft Foundry**

*Context.* Our service uses several Claude API features, and we plan to call Claude through Microsoft Foundry. Foundry supports most Claude features, so this note records what carries over and what needs another plan.

*What stays the same.* Foundry responses use the standard Claude API response format. The `usage` object is present, so the code that reads it keeps the same shape to work with.

*Features absent from Foundry.* Six are unsupported under either hosting option (Hosted on Azure or Hosted on Anthropic): the Message Batches API, the Models API, the Admin API, the Compliance API, the advisor tool and Claude Managed Agents. Any component built on one of these cannot be pointed at a Foundry endpoint.

*Absent features with a stated alternative.*

- Server-side fallback, requested through the `fallbacks` parameter, is not supported. We will adopt the client-side fallback pattern.
- Signing in with Claude is not supported. An app that needs it has to be created in an organization on the first-party Claude API.
- The user profile endpoints under `/v1/user_profiles` are not supported. Profiles get created on the Claude API.

*Access control.* We will use Microsoft Entra ID, which lets us govern access with Azure RBAC (role-based access control) and our existing identity management. That means enabling Entra ID authentication on the Foundry resource, getting an access token from Entra ID, and presenting it as `Authorization: Bearer {TOKEN}`.